**`git remote set-head origin <default-branch>`**

This command creates `origin/HEAD`, the ref that Claude Code's `/security-review` needs, by naming the remote's default branch. It works whenever the local tracking ref `origin/<default-branch>` exists:

```bash
git remote set-head origin <default-branch>
```

In single-branch clones that tracking ref may be absent. Fetch the branch first by running `git remote set-branches --add origin <branch>` and then `git fetch origin`, and repeat the set-head command afterward. Once the ref exists, rerun `/security-review`.